A developer at an online tutoring company edits a setting in the Kubernetes deployment that carries Claude's requests to a lesson-planning server. A new pod has trouble at startup, and he can't work out which log holds the reason.

With MCP tunnels in Claude Enterprise, proxy errors such as `no route for host` or `refused inner TLS handshake` appear in the proxy's log. Startup is a special case on Helm: a new pod logs its startup errors in its `check` container, so that container's log is the one to read. An install with the default name uses the name `mcp-tunnel` and keeps its settings in `values.yaml`.

Once he finds the cause and edits a setting to correct it, he has one more step, which is to apply the change to the install.